A developer at a logistics company tested a shipment-tracking agent with one long-running worker on her laptop, and now wants to serve real dispatchers. Her company runs a self-hosted Claude Managed Agents server, which has the same API as Anthropic's hosted service. A worker is the process that runs a session's tools, and her laptop worker runs every session's tools in a single process. That arrangement is for local experiments only.

In production, she starts one container for each session and runs `ant beta:worker run` inside it, following the spawn-script setup used for self-hosted sandboxes. Three things in that setup change on her own server. She keeps `ANTHROPIC_ENVIRONMENT_KEY` out of the container. She passes the work item's secret instead, through a file named by `ANTHROPIC_WORK_SECRET_FILE`. She also sets `ANTHROPIC_BASE_URL` to a server address that the container can reach.